**A pending Claude entry in App requests**

In Slack workspaces that require admin approval for apps, the Claude app used by Claude Tag can sit with a pending status under **Settings & administration** → **Manage apps** → **App requests**. The same wording can come up on the consent screen after clicking **Add to Slack**, and having approved the app earlier does not exempt a workspace admin from seeing it. Slack, not Claude, generates this message, which reads **Unapproved permissions requested**.